Authenticity, as taught in the Creative Value Lens lesson of Claude Academy's AI Fluency for Creative Work course, has two parts. One is the decisions in the work itself, and the other is what the audience perceives. The lens names three dimensions of value (Creative Expression, Human Connection and Distinctiveness), and authenticity ties most directly to Human Connection, the relationship that a work facilitates.